An operations director at a logistics company has funded work on logging, asset records, and recovery. Each month she hears that things are "improving," and she wants numbers that show whether this is true.

Anthropic Cybersecurity Lead Michael Moore suggests a metric for each area in "Seven security projects for defenders to start now" (December 18, 2026). Observability is tracked by how long it takes to answer the team's 10 incident questions, the ones it would need answered in the first hour of an incident, such as "Which hosts talked to this address?" The estate map is tracked by the share of assets with a verified owner and a recent update. Resilience is tracked by how long it takes to rebuild a critical service from scratch. The director can ask for two durations and one percentage, measured today as a baseline.